After several years of selling, a soap maker has a large Etsy shop with uneven listings. Some have plenty of pictures and others have hardly any. She has one free weekend for photography and wants to know where to begin.

The Bulk Photo & Video Upload for Etsy plugin, listed in the Claude marketplace, includes a skill for this called `find-photo-gaps`. It looks for four problems: Etsy listings with few photos, no video, no alt text (a written description of an image) or a weak main photo. It then lists what to add first. The skill is meant for when a seller asks which listings need better photos or wants a photo audit. The soap maker's question about where to start is such a request, and the list of what to add first gives her an order for the weekend.